An astronomy club runs an unattended Python script each night, in which Claude starts telescope image-stacking jobs. One night the script quits too early, and after a patch it hangs until morning. The developer wants clear exit rules.

The script uses async tools on the Claude Messages API, where a slow call stays `running` until the application sends its outcome. Anthropic's example Python loop ends in three cases:

1. Claude ends its turn and no call is running.
2. Claude ends its turn while a call is running, and none finishes within 30 minutes. If one does finish, the loop sends the late results and continues.
3. The response stops for another reason, such as `max_tokens`. The loop leaves that response out of `messages`.

The API measures no timeout, so the limit belongs to the application and should be longer than the slowest stacking job takes.